The Zoom plugin's phone skill reference, `crm-sample-validation.md`, adopts four architecture patterns from Zoom's CRM-Sample repository. First, Smart Embed is placed as a dedicated iframe sidebar component. Second, OAuth tokens are handled only on the server, using `next-auth` callbacks. Third, an API route reads the session token and calls the Zoom Phone APIs. Fourth, a client-side event listener receives Smart Embed message events. The plugin is a partner-built Claude plugin in the anthropics/knowledge-work-plugins repository.